# Code review: nightly audit job for a Claude Enterprise organization

The job records which Claude Tag settings apply in each Slack channel and how much the organization spent. Its own settings file reads:

```yaml
slack_audit:
  path_prefix: /v1/organizations/claude_tag/
  beta_header: experimental-claude-tag-2026-10-21
  key_scope: write:claude_tag
spend_report:
  enterprise_analytics_endpoints: [cost_report, user_cost_report]
```

**On `path_prefix` and `beta_header`: approved.** Both match the Claude Tag API as released in beta on October 23, 2026. Its endpoints show which settings apply in a channel and where each one comes from, which is what the audit needs. They also read and change settings on Slack channels and workspaces and attach Access bundles.

**On `key_scope`: please reconsider.** The API launched with two scopes, `read:claude_tag` and `write:claude_tag`. This job changes nothing, so ask for `read:claude_tag`. The credential has to be an Admin API key, and the organization's primary owner is the person who creates it, in claude.ai. Put that step in the setup instructions so the next maintainer knows whom to ask.

**On reuse: remove the README line about other teams.** It suggests pointing the job at the company's Claude Console organization. The Claude Tag API was released for Claude Enterprise organizations only and was not available to Claude Platform (Claude Console) organizations.

**On `enterprise_analytics_endpoints`: not blocking, but open a ticket.** On October 29, 2026, four endpoints of the Claude Enterprise Analytics API became legacy: `usage_report`, `cost_report`, `user_usage_report`, and `user_cost_report`. The separate Usage and Cost API got the same label that day. All of them remained supported, so the two calls here can ship as written. The ticket should cover a later move to the Usage and Cost Analytics API, which launched in beta on that date.